`thinking.block_binding` is a request field that a self-hosted Claude Managed Agents server sends together with the `thinking-binding-controls-2026-08-01` beta when `inference.thinking_binding` (`CMA_INFERENCE__THINKING_BINDING`) is on. The server can return a model's earlier thinking with each call so that the model keeps its reasoning. The setting exists for `anthropic`, for `bedrock`, and for `gateway` with `format: anthropic-messages`, and nowhere else. If it is off, or the provider doesn't offer it, models that omit thinking text by default lose their earlier reasoning, and no error reports the loss.